The International Rescue Committee (IRC) is an organization that delivers health care and humanitarian aid in some of the hardest places to work. According to Anthropic's customer Q&A with the IRC, it serves 16.8 million people annually, working through more than 2,700 health facilities in 40 countries. The Q&A profiles the IRC as a large organization in the nonprofit sector and names Claude Enterprise as the product it uses.